**Answering a "Heads up" note in Claude Code with one digit**

A single digit, typed alone while the prompt input is empty, is how you respond to a note from the opt-in "You should know" mod in Claude Code v2.1.287 or later. Take a note that offers `1: Learn more`, `2: Knew this already` and `0: Dismiss`. If you only want it gone, type `0` for **Dismiss**. If you also want the topic recorded as known when the note closes, type `2` for **Knew this already**.